JSON, XML and custom templates are the three forms that a prompt can use to define Claude's output format. A JSON specification might list the keys to return, an XML one might show the nested tags to fill, and a custom template shows whatever layout the developer designs. Precision is the point in each case: a precisely defined format leads Claude to follow every formatting element that is required. For JSON bound to a schema, Claude Platform's structured outputs feature is preferred unless more flexibility is needed.